Downloading Zoom recording files calls for authenticated requests, and leaving out the bearer token, the access credential sent with a request, is a common mistake. The reason is that a recording's download link often requires an Authorization header. This guidance comes from the Zoom plugin in Anthropic's knowledge-work-plugins repository: its recording pipeline example says to authenticate at the download step, and it lists following the link with no bearer token attached as a common pitfall. The link in question is the recording's `download_url`.